**What exactly should I ask our AWS admins? They want a specific question, and all I have is "Couldn't verify access" from linking our account in Anthropic's Verification Portal.**

Ask them this: "Does a resource control policy stop principals outside our AWS organization from assuming roles?" A policy like that can be the reason an AWS account won't verify.

Do two things before you send the question. Wait a minute and click **Try again**, since AWS can take that long to apply the setup. Then go through the likely causes that the Verification Portal lists under the message. The resource control policy is what to raise with the admins when none of those listed causes fits your case.